`FederationRuleMatch`, the object that decides whether an incoming JWT (JSON Web Token) qualifies under a Claude API federation rule, has a minimum content requirement. It must include at least one of `subject_prefix`, `claims` or `condition`. A `subject_prefix` that is a wildcard-only value like `*` does not count toward this requirement, and `audience` alone is not sufficient.